**Evaluating Claude Fable 5.1 for a bash and text editor harness. Any tool-calling surprises?**

We run long sessions on the Claude API in which the agent pokes around a project, and we count on it grabbing several things per turn.

**Answer:** Watch the number of parallel tool calls, the calls Claude issues together in one response. Claude Fable 5.1 may issue fewer of them than earlier models. The difference is most noticeable in long agent loops where the next reads are only implied. Bash and text editor harnesses like yours fall into that group, as do custom coding agents and computer use. Standard function calling is unaffected.

The remedy is a prompt change: add an instruction telling Claude Fable 5.1 to batch independent tool calls in the agent loop.